**Secret, Token and Token Endpoint Compared: Zoom Video SDK for Unity**

Three values in the Zoom Plugin's Video SDK Unity reference involve the token, and they are easy to confuse. The Zoom Plugin is a partner-built Claude plugin for Zoom integrations, published in the GitHub repository anthropics/knowledge-work-plugins. The table sets the three beside a fourth value, the participant's display name, which comes from the app side.

| Name | Status | Role | Origin |
| --- | --- | --- | --- |
| `ZOOM_VIDEO_SDK_SECRET` | Required, server only | Token signing secret | Zoom Marketplace -> Video SDK app -> App Credentials |
| `VIDEO_SDK_TOKEN_ENDPOINT` | Required | URL where the Unity app fetches its token | The developer's backend deployment config |
| `VIDEO_SDK_TOKEN` | Runtime-only | The token itself | Generated by the backend |
| `VIDEO_SDK_USER_NAME` | Runtime | Participant display name | Game/app profile identity |

The secret signs tokens, and the reference limits it to the server. The endpoint is an address rather than a credential: it tells the Unity app where to fetch a token, and the developer reads it from the configuration of their own backend deployment. The token is the thing fetched, and the reference says that it "should be short-lived and backend-generated."

`VIDEO_SDK_USER_NAME` and `VIDEO_SDK_TOKEN` are both runtime values, yet they originate on different sides. The user name is the name displayed for a participant and is drawn from the profile identity in the game or app. The token should be produced by the backend. Of the four values in the table, only the secret is looked up in Zoom Marketplace.